A systems administrator follows a link to cap Claude's monthly spending in Slack and lands on her own personal usage settings. She tries the address again with the same result. The address, `claude.ai/admin-settings/usage/claude-tag`, is the right one for the Claude Tag spend limit, but not every organization sees that page.

Three cases are redirected to personal usage settings: a trial organization that hasn't enabled usage billing, a single-seat Team plan, and an admin whose role can't view billing. A fourth case, an organization with a hybrid desktop deployment, is redirected to personal settings. She should check which of these describes her organization or her role. Separately, an organization that bills through a reseller doesn't have the page at all.